The self-hosted Agent Proxy (public beta) adds credentials to Claude Code session requests from three sources:

* **Its secrets file**: a YAML file on the proxy's machine. A credential in claude.ai names an entry in it with a secret reference.
* **Its own cloud identity**: on AWS or Google Cloud, the identity of the machine or pod it runs on.
* **Your organization's settings**: credentials saved in a bundle, a named set of access, in **Organization settings > Claude Tag**.

Anthropic stores a secret when you save the secret itself, or sign in to a service with OAuth, in your organization's settings.